**Q: I've heard both "2×" and "over 10×" quoted for prompt cleanup versus a Claude model upgrade. Which number is right?**

Both are, and they come from two arms of one measured migration. In the harder arm, with a heavily dated and extended prompt, upgrading the model alone barely moved accuracy, while auditing the same prompt recovered more than ten times the gap. In the milder arm, with lightly planted cruft, the measured gap was about 2×.

The multiple scales with how dated the prompt is, so neither figure is a general rule. Prompt cleanup can matter more than the upgrade itself. Audit the prompt first, then measure the effect on your own eval.